**Format rules for `slack.channel_id`, `slack.workspace_id` and Slack ID query parameters**

`slack.channel_id` and `slack.workspace_id` in a request body, along with the `slack_channel_id` and `slack_workspace_id` query parameters, hold Slack's own IDs in the Claude Tag API (beta, Claude Enterprise only). Such a value must satisfy all of these:

* The first letter fits: `C` or `G` for a channel, `T` for a workspace, `E` for an Enterprise Grid.
* Only capital letters and digits follow it.
* The length is 32 characters or fewer.

Breaking any rule returns `400`.